`aws-sts` is the name of the example federation issuer for AWS in Claude Workload Identity Federation (WIF). It registers the account's STS issuer URL with Anthropic and sets the `jwks` type to `discovery`. Discovery mode fits because that URL exposes a public JWKS (JSON Web Key Set) endpoint. The complete registration has three fields, with `<uuid>` replaced by the account's own value:

```json
{
  "name": "aws-sts",
  "issuer_url": "https://<uuid>.tokens.sts.global.api.aws",
  "jwks": { "type": "discovery" }
}
```